**Q: A coworker says our company already has self-hosted Claude Managed Agents, but I can't seem to get at it. Do I have to ask Anthropic myself?**

Probably not. If you're a member of a Claude Console organization that already has access, sign in to the Claude Console at https://platform.claude.com and switch to that organization. Ask your coworker which organization it is, and check that it's the one you have selected.

If it turns out that none of your organizations has access, the way to request self-hosted Claude Managed Agents is to contact your Anthropic account team.